A C# application that reaches Claude through Vertex, or through a Foundry deployment hosted on Azure, declares web search with `WebSearchTool20250305()`. That class is also the right one for models older than Claude 4.6. Otherwise, with Claude 4.6 or a later model such as Fable or Mythos, the Anthropic C# SDK has a variant with dynamic filtering, named `WebSearchTool20260318`. No beta endpoint is involved in web search.

```csharp
// Older models, Vertex, or Foundry hosted on Azure
var basicSearch = new ToolUnion(new WebSearchTool20250305());

// Claude 4.6 and later, including Fable and Mythos
var filteringSearch = new ToolUnion(new WebSearchTool20260318());
```